Code Review, the managed service in which Claude reviews pull requests, can keep an earlier review's result on github.com instead of starting a new review. Two conditions must both hold. First, the pull request still adds and removes the same lines, as after an empty commit, a clean merge of the base branch, or a clean rebase. Second, nobody has resolved the thread of an Important finding (a bug to fix before merging) since that review.